Halfway through a yoga class, the studio's assistant bot should go quiet, and at the end it should stop listening and shut its sound off. Marta, the studio's developer, is looking for the controls.

They live on the audio helper of the Zoom Video SDK for Linux, an `IZoomVideoSDKAudioHelper` returned by `getAudioHelper()` on the SDK object. The Zoom plugin's Linux guide in anthropics/knowledge-work-plugins lists five calls:

```cpp
IZoomVideoSDKAudioHelper* audio = video_sdk_obj->getAudioHelper();
audio->startAudio();
audio->stopAudio();
audio->muteAudio(true);
audio->subscribe();    // For raw data callbacks
audio->unSubscribe();
```

Marta starts with `startAudio()` and calls `subscribe()` so that raw audio data reaches her callbacks. `muteAudio(true)` handles the quiet stretch. At the end of class, `unSubscribe()` drops the subscription and `stopAudio()` stops audio. The capital S in `unSubscribe` is part of the name.